**New to Claude Code here. Auto mode keeps not running things because of a missing "verdict". How do I see the actual wording, and can I just okay the actions myself?**

In an interactive Claude Code session, press `Ctrl+O`. That opens the transcript viewer, where the text of the denial is available to read. A denial that says `gave no verdict` means auto mode, which has a classifier check actions on your behalf, got no usable verdict from server-side classifier review. Reading it is worthwhile, because it names a category in parentheses, such as `(timed out)`, when Claude Code can determine one.

And yes, you can take over the approvals. Switch out of auto mode, and you approve the actions yourself instead of depending on the server's verdict.